The k12-check-for-understanding skill in Anthropic's k12-teacher-skills repository ends with a cross-cutting checklist for the math Checks for Understanding that Claude builds. Three of its entries concern focus, size, and routing. The focus must be confirmed with the teacher first, and every item scoped to it. The check has 1–3 items, no more. The coherence map must ground every route that distinguishes a prior-grade need from an on-grade one in the teacher guide's next steps.